Aiko, a technical writer, assigns documentation issues to an agent in Linear. She would like its work to be checked against her written criteria and reworked, rather than answered in one pass.

The Linear × Claude Managed Agents bridge in anthropics/claude-quickstarts lists an Outcomes extension for this goal. It is a rubric-graded iterate loop, meaning the work is graded against a rubric and iterated on. To enable it, the bridge sends a `user.define_outcome` event in place of the `user.message` event. Session-side edits in this project go in `src/agent.ts`. For the event's exact fields, the project's `CLAUDE.md` points to the `/claude-api` skill's `shared/managed-agents-*.md` docs. It also has Claude offer Outcomes only once the base bridge works.